At a logistics firm, Marcus has copied nearly the same shipment table into six tools on three Model Context Protocol (MCP) servers. Each tweak means editing every copy, and he wonders whether the standard will offer something better.

His tables are views in MCP Apps, the official extension for interactive user interfaces over MCP. The MCP Apps Working Group names this kind of problem view sprawl. Its charter (initial version 2026-05-21) lists a workstream to address view sprawl across tools and servers through reusable and independent views. The champions are Max Stoiber (@mstoiber-oai), Ido Salomon (@idosal), and Liad Yosef (@liady). The status is In Progress with no target date, so Marcus should not treat it as finished. He can watch the issue tracker and pull requests of the modelcontextprotocol/ext-apps GitHub repository for the live work.